Timing the Claude API call to the end customer's request is the way to give them a working link to Anthropic's Verification Portal. A link generated ahead of time and emailed may have stopped working when the message is read, since it lasts roughly one hour. A click in your interface that triggers creation avoids this. Repeat visits within the window are fine. The cutoff for each user profile enrollment link is returned in the response's `expires_at` field.